**What does Step 2 of the clinical-trial-protocol skill actually produce?**

Step 2 is the "Clinical Protocol Foundation" subskill, defined in `references/02-protocol-foundation.md` inside the clinical-trial-protocol Claude Code skill in Anthropic's anthropics/healthcare GitHub repository. Its job is to generate a formal title page and the foundation sections, numbered 1 through 6, of a clinical study protocol. The framework it builds includes compliance statements, a study summary, an introduction, objectives, the study design and population criteria. Bear in mind that the skill's README describes its output as a preliminary protocol only, which does not constitute official FDA or IRB determination or approval and does not substitute for professional biostatistician review, FDA Pre-Submission meetings or legal review.